**What does the megabyte figure beside an HTTP status mean?**

*In the Inference hooks error list I see a status code followed by a size. Is that how big our server's response was?*

It's the other direction. For Claude Enterprise organizations using Inference hooks, a `DlpWebhookStatusError` entry under **Recent errors** means your AI security server (the endpoint that returns allow or deny verdicts) answered with something other than 200. Such an entry can show two extra details: the HTTP status your server returned, and the size of the request body that Anthropic sent to it. `HTTP 413` · `1.3 MB` tells you that your server answered 413 to a 1.3 MB request. Only the size is shown; entries never include the request's content.